Greta owns a brewery taproom. Her single conversation with her agent mixes shift schedules, wholesale leads, and plans for a trivia night, and the staffing discussion keeps resurfacing among everything else. She has begun prefixing messages with "STAFF:" so she can find them.

Claude Duet (research preview), the proactive agent she uses, offers channels for this. A channel is a separate space for one topic, kept apart from the main thread. All channels share the same memory, so splitting a topic off doesn't give it a separate store of context.

Channels are optional, and nobody needs them to get started. The time to add one is when a subject keeps returning and you'd like it on its own. Some people keep a channel per client, while others keep one per area of the business, such as sales, staffing, and events. Greta can begin with staffing.